Curators at a regional museum want a tool that researches objects in the collection and drafts audio-guide scripts. The lone developer has picked Claude Fable 5.2 on the Claude API but has no idea how hard the model should work on each object, and is tempted to guess.

The relevant setting is effort, the level that controls how much Claude Fable 5.2 thinks and how much time and how many tokens a turn uses. Its default for this model on the Claude API is `high`, and `high` is also the recommended starting point.

From there, evidence decides. The developer assembles evals, meaning test cases the team can grade, such as twenty objects with curator-approved scripts. After running them at `high`, the developer tries a step down or up and keeps whichever level the museum's own results support.